An auto repair shop owner is reviewing this period's pay at the end of a long day. Several irregularities have turned up in his mechanics' hours, including a missing time-clock punch, and he would rather approve everything in one go.

The plan-payroll skill in Anthropic's Small Business plugin does not present them that way. In Step 3 of its chain, the payroll-prep skill walks through each anomaly separately, with every flag tied to the person it belongs to. Claude is told not to collapse the flags into a single "looks good?" question. The skill gives its reason in a few words: "each one is a person's pay."

In practice, the shop owner considers the missing punch for that mechanic on its own and then moves to the next flag. Any flags left open appear in the chain's closing recap.